# For administrators: what Claude Code's `hipaa-default` mod enforces, and where it stops

Claude Code applies its rules to the model, but the calls made by a mod (a hooks-based plugin) or by a settings hook are their author's code and are not held to those rules. For an organization under HIPAA, the `hipaa-default` mod holds these calls to what an administrator blocked or denied.

**What produces a block.** The mod acts where `ceiling` is `deny`. An MCP tool gets that value if it is blocked for the organization or the member's role, marked `always_deny` by a host, or named by a deny rule in managed settings. A call of any tool gets it if a managed deny rule covers the call, including its content, as in `Bash(rm *)` or `Read(path)`; matching works as it does for the model.

**What does not.** A person's or a repository's rule or switch is not a block. That changes where Claude Desktop launches Claude Code through an SSH host's own launcher, or where `--managed-settings` cannot be read: denies sent as `--settings` or `--disallowedTools` then count as managed, and a tool the person turned off counts as blocked.

**Who is exempt.** Code that `next.origin.isOrganizations` identifies as the organization's passes, such as a settings hook known to be yours. A hook whose owner could not be told is refused. If you blocked a connector, its gateway still refuses your own code's calls.

**What is left alone.** The mod does not hold a shell form that Claude Code merely asks the model's user about, nor a rule that a tool applies only while running. A tool set to ask runs for a mod or hook without anyone being asked. No card appears and nothing on `$` is called. A failing hook's `.catch` refuses and passes the same callers.